**Making a failed MCP tool call count as failed**

Returning a sentence that describes a problem doesn't make a tool call a failure. In the MCP Python SDK, a string returned from a tool function is delivered as a successful result, whatever its words say. A tool that changes data, such as one that books meeting rooms for Claude, needs a real error when something goes wrong. It gets one by raising `ToolError`, which flags the result as failed:

```python
raise ToolError(
    "The booking may or may not have gone through. "
    "Do not retry or book another room. Ask the person to check."
)
```